CKAN MCP Server is described in its Claude marketplace listing as an "MCP server for interacting with CKAN-based open data portals." According to that listing, its tools cover four areas. They are advanced dataset search with Solr syntax, DataStore queries for analyzing tabular data, exploration of organizations and groups, and complete access to metadata.